Teammates keep asking Luis why a skill's setup command gets skipped, so he wants his blocking script to explain itself. One colleague, working with Remote Control connected, never sees an explanation at all.

Luis's script is a Claude Code `PreSkillShellCommand` hook (v2.1.332 or later), which runs before injected commands, the shell commands a skill runs while loading. Where the reason goes depends on how the script blocks:

- Exiting 2: write the reason to stderr
- Returning `permissionDecision`: set `permissionDecisionReason`
- Returning top-level `decision`: set `reason`

For example:

```bash
echo "Run setup from the staging branch" >&2
exit 2
```

The colleague's case is expected. While Remote Control is connected, the hook still blocks the command, but neither the user nor Claude sees the reason. It can be found in the debug log.